**Decision guide: diagnosing cost basis problems in TRES Finance**

This guide follows the tres-cost-basis skill from the TRES Finance plugin for Claude Code. It matches what TRES Finance reports to what the skill says it means.

**An asset has a balance but no cost basis.** The usual reasons are missing fiat values, no transactions, or an unverified or spam asset. The skill tells Claude to list it apart from costed assets with Asset, Wallet, Holdings and a note on the likely cause, such as spam token, NFT or missing fiat.

**A financial issue appears.** Financial issues are problems detected during calculation, and each has a lowercase `type`:

- `missing_fiat`: a sub-transaction has no fiat price, which affects cost basis accuracy. A bulk fiat edit can resolve it.
- `negative_balance`: more was sold than acquired and inventory went below zero. Missing inflow transactions are the usual cause.
- `result_was_rounded`: minor rounding happened during calculation. Severity is low.
- `ignored`: a sub-transaction was skipped, for example an internal transfer to the same account.
- `no_opposite_tx`: an internal transfer lacks a matching counterpart.
- `circular_internal_sbxs`: internal transfer matching contains a circular dependency.

**The historical price of a single token is needed.** The `getStatelessPricing` query handles one asset at a specific time:

```graphql
query GetStatelessPricing(
  $platform: Platform!,
  $assetIdentifier: String!,
  $currencies: [Currency]!,
  $timestamp: DateTime
) {
  getStatelessPricing(
    platform: $platform,
    assetIdentifier: $assetIdentifier,
    currencies: $currencies,
    timestamp: $timestamp
  ) {
    prices
    assetClassId
    symbol
  }
}
```

`platform` takes a value such as "ETHEREUM", `assetIdentifier` can be a contract address, and `timestamp` may be omitted. A successful answer carries `prices` in the form `{"usd": 0.015}`.